**Q: I'm new to Claude Code. Is there a way to make Claude think more, or less, before it answers me?**

Yes. Claude Code gives you two controls over how much Claude reasons before responding: the effort level and the extended thinking settings.

The effort level governs adaptive reasoning. With adaptive reasoning, the model decides at each step whether to think and how much, judging by how complex the task is. The effort level is how you steer that behavior. You can change it inside a session with the `/effort` command or the `/model` picker, or at launch with the `--effort` flag. Not every model supports effort, and the levels on offer depend on which model your session runs.